**The examples I've seen for Claude Platform on AWS use `us-west-2`, so I assumed that's the only region. Can I choose another, and can I do it in code?**

`us-west-2` is only a sample value: all AWS commercial regions are supported. Either set the `AWS_REGION` environment variable or pass the region when you create the SDK client. The option's name depends on the language:

| SDK language | Region option |
| --- | --- |
| Python | `aws_region` |
| TypeScript, PHP | `awsRegion` |
| Go | `AWSRegion` |
| Java, Rust | `.region()` |
| C# | `AwsClientOptions.AwsRegion` |

Because a workspace is bound to a single AWS region, give the client your workspace's region.